A piano teacher has taught for years on word of mouth, and parents keep asking where they can read about her lessons online. She has never made a web page and doesn't want to learn a separate design program. She already talks things through with Claude and wonders whether a real website could come out of one of those chats.

Sitelas is a plugin listed in the Claude marketplace for that purpose. Its listing puts it this way: "Build, edit and publish real websites from the conversation." All three jobs, making the site, changing it and putting it online, take place in the conversation itself. For the teacher, the starting point is the Sitelas entry at claude.com/marketplace/plugins/sitelas. The listing says that a user begins by describing the site they want, which in her case means the lessons she offers and how families can reach her.